**We run on AWS. Does that mean my Claude Code runners need the Bedrock endpoint open?**

Where the runner is hosted isn't the condition. What matters is where it sends model requests. A runner in a Claude Code self-hosted environment (public beta on Team and Enterprise plans) needs your cloud provider's endpoints only when it sends model requests to Amazon Bedrock or Google Cloud's Agent Platform.

In that case, allow port 443 to the provider's endpoints for model requests, model lookups, and renewing credentials. Examples are `bedrock-runtime.us-east-1.amazonaws.com` and `aiplatform.googleapis.com`. Without a self-hosted Agent Proxy, `api.anthropic.com` remains a required host, because it also carries the runner control plane and session streaming.